The Streamable HTTP transport of the Model Context Protocol (MCP), revision 2026-07-28, mirrors selected fields from the message body into HTTP headers. The purpose is to let intermediaries route and inspect requests without parsing the body. The headers are copies only, and the message body continues to be the source of truth for that metadata.